A `JsonValue.Visitor` is the object handed to `JsonValue.accept(...)` in the Anthropic Java SDK so that code can branch on a value's JSON type. Its methods include `visitNull()`, `visitBoolean(boolean value)`, `visitNumber(Number value)`, `visitString`, `visitArray`, `visitObject` and `visitMissing`. Below, `jsonValue` is a `JsonValue` taken from a Claude API response.

```java
String kind = jsonValue.accept(new JsonValue.Visitor<>() {
    @Override
    public String visitBoolean(boolean value) {
        return "It's a boolean!";
    }

    @Override
    public String visitNumber(Number value) {
        return "It's a number!";
    }
});
```

Methods left unimplemented delegate to `visitDefault`, which throws unless it is overridden.